**`linked_organization_billing_unavailable` in a `/v1/messages` stream**

`linked_organization_billing_unavailable` can arrive inside a streamed Claude API reply in Claude Platform linked billing (beta), usually because the customer's credit ran out. On `/v1/messages`, the HTTP status is already `200` when the reply is cut. The error comes as an `error` event with these values:

```text
error.type                billing_error
error.details.error_code  linked_organization_billing_unavailable
```

The Anthropic SDK's error class for a `402`, such as `PaymentRequiredException` in Java and PHP, doesn't catch it.